An omitted boolean becomes `false` in one case and stays untouched in the other. When you create an environment-variable credential in a Claude Managed Agents vault and send only `{"header": true}` as the location object, `body` resolves to `false`. When you update an existing credential and send only `{"body": false}`, nothing happens to `header`; just body substitution is switched off. This split between defaulting on create and per-field merging on update is how `injection_location` treats an object that supplies one of its two fields.